Hiroshi administers Claude Enterprise for an architecture firm. He wants everyone in the design group to start with the same spending cap, and he has been searching the API for a way to send a group name in the request.

The Set Spend Limit method (`POST /v1/organizations/spend_limits`, part of the Claude API's beta organization reference) is not where that default is set. For a Claude Enterprise organization, seat-tier, group and organization-level default spend limits are configured in claude.ai. Through this method, an Enterprise organization sets only `user` limits, each of which applies to a single member identified by `user_id`.

Hiroshi therefore sets the design group's default in claude.ai and uses the API when one particular architect needs an individual cap. Sending an `organization` or `workspace` scope from his Enterprise organization would return HTTP 400.